`mid-conversation-tool-changes-2026-07-01` becomes redundant on a Claude API request that already sends the `inline-tools-2026-09-15` beta header. The newer header enables changes by value, where the full tool definition is written in a system message, and it covers changes by reference too. Placement rules for the `role: "system"` message that carries the change are identical for both. One of those shared rules is that a tool change cannot come directly after a paused assistant turn.